A developer generating a very long reference manual with Claude Opus 4.6 estimates the result at 250K tokens. A synchronous Messages API call cannot return that much, because its output limit for this model is 128K tokens. The estimate does fall under the 300K-token limit available in beta for batch work. Reaching that limit requires submitting the job to the Message Batches API with the `output-300k-2026-03-24` beta header.